**I keep seeing "Cube" among the Claude plugins and honestly have no idea what kind of company it is. Is it an accounting ledger, a BI tool, something else?**

In its Claude marketplace listing, titled Cube Software, Cube describes itself as an agentic FP&A platform. FP&A stands for financial planning and analysis. Cube's own sentence reads: "Cube is the agentic FP&A platform that helps finance teams shape what happens next." The intended users are finance teams, and the listing groups what they can do with Claude under two headings: understanding what is happening and evaluating what should change. That characterization is Cube's claim about its own product.